PDF Tools, a Claude marketplace plugin, does not currently bundle OCR (text recognition) in its local runtime, according to its listing. The plugin keeps rendering and text recognition distinct: page renders and region renders are raster images, not OCR text. Optional local OCR is described as planned rather than shipped.